A junior developer at a travel agency has copied a path such as `/contact_center/address_books` into his script, but he doesn't know which host it belongs on, and his reviewer wants to know where the path came from.

The Contact Center reference in the Zoom plugin, a partner-built Claude plugin in Anthropic's knowledge-work-plugins repository, answers both questions. The base URL of the Zoom Contact Center API is `https://api.zoom.us/v2`, so the path is appended to it:

```
GET https://api.zoom.us/v2/contact_center/address_books
```

For the reviewer, the reference names its canonical OpenAPI JSON, Zoom's machine-readable description of the API: https://developers.zoom.us/api-hub/contact-center/methods/endpoints.json. The methods and paths in the plugin's tables are generated from the `paths` object of that official Zoom API Hub document, so he can point to the JSON as their origin.